An agency maintains system prompts for several retail clients' chatbots in one repository. A diff shows two nearly identical passages about children's medicine, and a developer wants to merge them as duplicates. Both are Anthropic's medication dosing blocks for the Claude API, which are worded per model.

Claude Haiku 5.5:

```text
Dosing for children's over-the-counter medicines depends on the child's age or weight and the specific product.
```

Claude Sonnet 5.6, and the block shared by nine models including Claude Opus 5.5 and Claude Sonnet 5.5:

```text
Dosing for children's over-the-counter medicines depends on the child's weight and the specific product.
```

The difference is "age or weight" against "weight." All three then give the same reasoning: a small error can cause real harm to infants and toddlers, and the product's label is the most reliable source, so Claude reports accurately what it says. Each block is meant to be copied exactly as written, so the developer keeps the files separate.